New to the team behind a podcast-editing tool, a developer is asked to stop the show-notes feature from having the same style guide processed on every call. His first instinct is to search for the API call and add a flag there.

The feature he needs is prompt caching in the Claude API, and the first step comes earlier: trace the prompt assembly path. That means finding where `system`, `tools` and `messages` are constructed and identifying every input that flows into them, whether it is the style guide, the episode transcript or a request ID added by a helper.

The inventory matters because caching is a prefix match on exact bytes, and one overlooked changing value invalidates everything after it. With the list complete, each input can be classified as never changing, or as changing per session, per turn or per request. Placing `cache_control` markers comes later.